Keeping the secret token of a Zoom Team Chat webhook out of source code is the fifth best practice offered by the Zoom plugin (partner-built, in Anthropic's knowledge-work-plugins repository). Rather than assigning a literal string such as `'abc123xyz'`, which its webhook guide flags as a hardcoded secret, the server should load the value from the environment at runtime:

```javascript
const SECRET_TOKEN = process.env.ZOOM_VERIFICATION_TOKEN;
```

The variable name used throughout the guide is `ZOOM_VERIFICATION_TOKEN`.